**Aspect-preserving downscaling under two limits**

Automatic image resizing in the Claude API shrinks an oversized image to the largest size that keeps its aspect ratio and meets two conditions at once: the long-edge limit and the visual-token limit. Those are 2576 px and 4784 tokens on Claude 4.7 and later models, and 1568 px and 1568 tokens on all others, with cost given by `ceil(width / 28) * ceil(height / 28)`. For most photos and screenshots the token limit is the one that decides. The resulting size therefore has to be computed, not estimated by scaling to the edge limit.